**Review checklist for a research synthesis**

A reviewer can put these questions to a draft produced with the synthesize-research skill in Anthropic's product-management plugin. Each one reflects guidance in the skill.

**Structure**
- Does the document use clear headers and structured formatting?
- Could someone read any single finding and understand it without reading the rest? The skill wants each finding to stand on its own.

**Evidence**
- Are survey figures paired with their explanations? The recommended pattern of combined evidence states that some percentage of surveyed users report difficulty with X, labeled as survey data, and that interviews reveal the reason is Y, labeled as a qualitative finding.

**Opportunity sizing (estimates of how much a finding matters)**
- Are assumptions and confidence levels transparent?
- Is the math behind each estimate shown?
- Do ranges replace false precision, as in the skill's illustration of "1,500-2,500 users monthly" instead of "2,137 users monthly"?
- Have opportunities been compared with each other to give a relative ranking, not only absolute scores?

**Personas (profiles of user groups)**
- Does each profile open with a name and a one-line description?
- Are all six template sections present? They are who they are; what they are trying to accomplish, including goals, jobs to be done and measures of success; how they use the product; key pain points, with the top 3 frustrations or unmet needs and any workarounds; what they value, including what would make them switch or churn; and 2-3 verbatim representative quotes.
- Is any persona fictional, built on assumptions rather than research data?
- Is any persona static, never updated as the product and market evolve?
- Does each persona change a product decision? The skill says one that changes none is not useful.